**Switched model families, lost the clarifying question**

*With Claude Opus, "What's the weather?" got a "which city?" reply. On Claude Sonnet I got a `get_weather` call with a city nobody typed. Is that expected?*

Yes, the two families differ when a prompt lacks a required tool parameter. Claude Opus is much more likely to recognize the gap and ask. Claude Sonnet might ask, especially when prompted to think before outputting a tool request, but it might also infer a reasonable value:

```json
{
  "type": "tool_use",
  "id": "toolu_01A09q90qw90lq917835lq9",
  "name": "get_weather",
  "input": { "location": "New York, NY", "unit": "fahrenheit" }
}
```

Prompting Sonnet to think first makes the question more likely. None of this behavior is guaranteed on the Claude API, particularly with more ambiguous prompts and less capable models.